IDs of uploaded skills and created subagents appear in the resolved config for a Claude Managed Agent template from `anthropics/financial-services`:

```yaml
skills: [{type: custom, skill_id: <uploaded-id>}]
callable_agents: [{type: agent, id: <created-id>, version: latest}]
```

Anthropic's manifests point to files instead, and the deploy script fills in the IDs. The first line above comes from `skills: [{path: ../../...}]`, and the second from `callable_agents: [{manifest: ./subagents/x.yaml}]`. To upload every `skills/*` under a plugin directory as `{type: custom, skill_id: ...}` entries, an `agent.yaml` file uses `skills: [{from_plugin: ../../plugins/agent-plugins/<slug>}]`.